`matters/[matter-slug]/` is the per-matter folder in the `litigation-legal` plugin from the anthropics/claude-for-legal repository, and it is the place where humans read and edit. The slug is the matter's short identifier. Each such folder contains two files: `matter.md`, which holds the narrative intake, theory and posture, and `history.md`, which is an append-only event log.

```
└── [matter-slug]/
    ├── matter.md              # narrative intake + theory + posture
    └── history.md             # append-only event log
```